**Finance wants a per-seat quote for the Claude apps gateway before we roll it out to 200 engineers. Where do I find the license price?**

There isn't one to quote. The Claude apps gateway carries no separate license and no per-seat fee, because it ships as part of the `claude` binary, the same program that provides Claude Code.

Two costs do belong in the budget. The first is inference, which your organization pays for through its existing commitment. The second is the compute that hosts the gateway itself. For the finance request, list those two items and leave the license line empty.